**Q: I'm terrible at filling in my hours. We use Productive at work, so how much of the time tracking side could I hand over to Claude?**

The Productive connector for Claude covers three parts of time tracking, according to its Claude marketplace listing. First, it can log, update and delete time entries, so you can record hours and also correct or remove an entry afterwards. Second, it can start and stop timers. Third, it can manage timesheet submissions. Logging time against a project is one of the examples that the listing itself gives. Claude works with your live Productive data under the permissions you have in the app, the listing says.